# What the runner writes and what the report decides in a Claude eval

An eval built with `/claude-api build-eval` splits work between the runner, which records what happened, and the report tooling, which interprets it. Knowing the boundary shows where to make a change.

The runner owns the raw files. Each case gets a JSON object in `results.jsonl` and a full conversation in `traces/<id>_rep<k>.json`, while each attempt that produced nothing scorable gets a line in `errors.jsonl`. The report turns that sidecar into an error count per variant, displayed beside the case count.

Scores cross the boundary through one field. The report adapter reads `grade` and nothing else, so when several metrics are declared, a lone bool or number there gives dashes in every metric column. The repair is on the runner's side: emit a `{metric_id: number}` dict.

Cost is not the runner's job. It stores `model` and `usage`, plus `judge_model` and `judge_usage` for model-graded evals, and `cost_usd` is derived from those pairs later, with cache writes at 1.25× the input price and a cache read price that depends on the model. Omitting the judge pair can conceal up to half the spend.

Presentation is steered from `.claude/hillclimb/<flow>/_state.json`:

- `metrics` order sets the headline: the first entry with `kind: "binary"`, or simply the first entry if no metric is binary. The important metric belongs ahead of any constant format check, because `--verify`, the trajectory file, the lite report and the Summary tab all follow that choice.
- `perf_fields` lists the per-case fields really measured, replacing default columns that would show zeros.
- `prices: {model_id: {in, out}}` covers models that the full viewer's built-in price table lacks.